**What a follow-up request contains after tool results are added (Python)**

Writing the request that asks Claude to continue after a tool has run? In Anthropic's tool-using agent tutorial it matches the opening request. The tool definitions go out again as `tools=tools`, the grown history as `messages=messages`, the model remains `"claude-opus-5-6"` and `max_tokens` stays at `1024`. The client is the one built at the top of the program with `anthropic.Anthropic()`. Whether it sits before the `while` loop or inside it, the Messages API method taking these arguments is `client.messages.create`.